**Claude Fable 5.2, Claude Mythos 5.2, Claude Opus 5.6 and Claude Sonnet 5.6: universal enforcement**

Claude Fable 5.2, Claude Mythos 5.2, Claude Opus 5.6 and Claude Sonnet 5.6 apply the preserved-thinking check, also called the history-editing check, to every account. The check rejects a thinking block with a 400 when the system prompt, tool list or an earlier message has changed since the block was produced. The Message Batches API is the exception in how a failure surfaces: an item there is `errored` only when `thinking.block_binding.prefix_mismatch_behavior` (beta `thinking-binding-controls-2026-08-01`) is set to `"error"`.